**Summarizing automatically at 100,000 input tokens with the TypeScript tool runner**

Suppose a Claude tool runner written in TypeScript should have its conversation compacted (summarized) without manual calls once it hits 100,000 input tokens. On the SDK for API version `2026-10-21`, server-side compaction does this job. Keep your normal runner parameters and add two more: `betas` with `"compact-2026-01-12"`, and `context_management` with an edit that carries the threshold in `trigger.value`. That edit's type is `compact_20260112`.

```typescript
client.beta.messages.toolRunner({
  // ...
  betas: ["compact-2026-01-12"],
  context_management: {
    edits: [{
      type: "compact_20260112",
      trigger: { type: "input_tokens", value: 100_000 }
    }]
  }
});
```